A deputy budget officer at a state wildlife agency, an Owner of its Claude for government organization, receives a low-funds email that quotes a percentage remaining. His spreadsheet divides the remaining money by everything that was added, including an amount that lapsed unspent, and it produces a different figure.

The email is a spend alert, sent to Owners and Primary Owners as the billing account's balance runs low, along with a banner in the organization admin portal. For an organization that can see the balance, both state what percentage of its credits is left, not counting credits that expired. His spreadsheet counts them. An organization can see the balance on the **Billing** page when it uses self-managed seat tiers and either manages the account or is the only organization on it.